# What the Chat SDK web adapter leaves to the application

The Chat SDK × Claude Managed Agents quickstart (`managed-agents/chat-sdk` in `anthropics/claude-quickstarts`) runs on the Chat SDK's web adapter. Compared with chat platforms, the browser supplies less, and the quickstart fills each gap.

| Concern | Chat platforms | Web adapter | Quickstart's answer |
|---|---|---|---|
| Request identity | Slack and WhatsApp sign every webhook | A browser request proves nothing | `getUser` in `src/bot.ts` |
| Cards | JSX renders natively: Block Kit on Slack, Adaptive Cards on Teams | No card renderer in v1; sends `fallbackText` | JSON in a fenced `card` block, styled by `web/app.tsx` |

**Identity.** `getUser` is the security boundary for every route that exposes a conversation. The adapter invokes it for each `/api/chat` POST, while `src/app.ts` repeats the check through `authenticate` before serving `/api/activity`, `/api/sessions` or `/api/history`. A `null` result yields a 401 on all of them.

**Cards.** A single post serves both kinds of surface. Platforms with a renderer use the JSX, and the browser receives the ```` ```card ```` fence.

**Progress.** The web has no typing indicator, as `startTyping` is a no-op there. `useChat` computes `status` from the response and keeps it at `"streaming"` from the opening of the stream to the end of the turn, which gives the page a working indicator for the full research run with no extra plumbing. The lasting signal is the agent's "on it" acknowledgment, an actual `agent.message` prompted in `setup/agent-config.ts`.